`AskUserQuestion` appends a free-text "Other" option to a question automatically, so Claude does not add one by hand. The tool presents decisions to the user as selectable options. In `/claude-api build-eval`, the `claude-api` skill's workflow for building an eval of a Claude app, a single call batches up to four related questions, and each question carries two to four concrete options.